In an Anthropic-hosted environment, a request to GitHub won't receive a Claude Tag Bundle credential, and neither will a request made by Claude's fetch tool. Adding the host to a credential can succeed, yet that acceptance doesn't make the credential take effect. The reason is that both kinds of request fall outside what domain entries cover, and credentials have no effect on such requests. This limit applies to the Claude Tag API, which Claude Enterprise organizations alone can use and which is in beta.